In Workload Identity Federation (WIF) on Claude Platform, a profile is a named configuration file. Two readers share it: the Anthropic SDK and the `ant` CLI. A profile can carry federation parameters such as the federation rule ID and the organization ID, so a team can ship those parameters with a container image. Profiles also let a developer switch between environments while the application code stays untouched.